**Q: Are the diagrams Claude draws in chat just templates filled from some data feed, like its weather card?**

No, they work differently. The weather and recipe widgets in Claude display real-world data from a fixed source; weather, for instance, is powered by Google Maps. Custom visuals, the diagrams, charts and interactive elements that Claude builds in the conversation, don't pull from a fixed data source. Claude generates the layout, the logic and the interactivity specifically for the question you asked, so a flowchart explaining a process is made from scratch for that request.

Custom visuals are a beta feature and are limited to Claude on web and desktop.